**Request signing** is the area of the Inference hooks settings (Claude Enterprise) that holds the signing secret button. It reads **Generate secret** when the organization has no secret and **Rotate secret** afterward. Rotating cuts over immediately: you see the new secret once, you cannot retrieve the old one, and no request carries signatures from both, so no overlap period exists. Requests signed with the previous secret can still show up for a short time after rotation, and your AI security server needs to handle that switchover.